**Q: I'm pulling together material before trying trade-study-report in Claude for Manufacturing. What can it take in, and where do the cost numbers come from?**

The core input is the trade study matrix of criteria, weights and options, in Excel, in Word, or defined in conversation. Alongside it the skill uses analysis results per option, such as simulation reports, test data or spreadsheets, and a Microsoft 365 document of requirements and constraints. Prior trade studies serve for format and precedent. Your plant's memo template comes from `## Plant context`, where it is captured during the plugin's `onboarding` skill. A variant manifest from the `design-space-explore` skill is also an input when one exists. Cost per option comes from NetSuite standard cost, from Infor M3 last purchase price, or from estimates.